Nikhil is changing a mobile app and its backend together in one cloud session, and he keeps losing track of which codebase a change belongs to. His admin, meanwhile, wants to tell at a glance which environments Anthropic hosts and which the company runs.

Claude Code 2.1.334 improved both views in Claude Code on the web. In cloud sessions with several repositories, the Changes pane names the repository and can switch it. Diff comments, the notes left on changed lines, now usually tell Claude which repository they concern, though not in every case. Nikhil reads the name in the pane and switches between app and backend there.

In admin settings, the Default environment list groups environments under two headings, Anthropic-hosted and Self-hosted, which gives the admin the split she wants.